A paralegal at a small furniture maker has three changes to make in the company's list of trademarks and patents on one morning. A filing went in last week, outside docket software holds newer dates, and management has given up on one mark. All three go through one command of the portfolio skill in the ip-legal plugin of Anthropic's claude-for-legal GitHub repository:

```
/ip-legal:portfolio --update
```

This is Mode 4 of the skill, and it has three sub-modes. A manual update records that a maintenance filing or fee payment was made. A sync pulls the latest docket from a connected IP management system, such as Anaqua or CPA Global, and reconciles it with the skill's register in `portfolio.yaml`. A status change alters an asset's standing, for example marking it abandoned. Her three tasks map onto the three sub-modes one for one.